**Do my people still have to pick chat or Cowork up front?**

*"I run a Claude Team org. Colleagues keep asking whether to open a chat or Cowork. Can we skip that choice?"*

Yes. The new unified Claude experience combines chat and Cowork on web, desktop, and mobile, so every chat starts the same way. When a task needs to run code or work with files, Claude continues that same chat in a Cowork cloud session, an Anthropic-managed cloud environment, and returns the finished work for review. Nobody is asked to switch modes.

On Team plans, the setting is called **Chat and Cowork unified** and sits in Organization settings > Capabilities. An Owner or Primary Owner turns it on for the whole organization. Users who don't see the change right away should refresh the Claude app.